**Q: Quickest way to wipe a setting in my agent's `multiagent` block back to factory state?**

Send it as `null`. In a Claude Managed Agents update that stays on `multiagent_20261001`, a `null` setting or field takes its default, along with everything nested in it, no matter what was stored. For `advisor`, that default is disabled; for `workflows` and `subagents`, it is enabled.

```json
{
  "multiagent": {
    "type": "multiagent_20261001",
    "advisor": null
  }
}
```

A change of `type` also discards stored values. If the setting you send has a different `type` than the stored one, it replaces the stored setting, and any field you omit from it gets its default instead of the old value. Managed Agents is in beta, and Amazon Bedrock doesn't support this block type.